**Do Ruby comments help Claude understand my fields?**

*I've been writing `#` comments above the fields of my `Anthropic::BaseModel` class to explain them. A colleague says there's a proper way to get that explanation into the structured outputs schema.*

Your colleague means the `doc:` keyword. In the Claude Ruby SDK, passing `doc:` on a field declaration adds a description to that field, which makes the generated schema more informative. It follows the field's name and type:

```ruby
class FamousNumber < Anthropic::BaseModel
  required :value, Float
  optional :reason, String, doc: "why is this number mathematically significant?"
end
```

The string explains what `reason` should contain, which the bare name and the `String` type leave open. Move any explanation that belongs in the schema from your comments into `doc:`. In this example, only `reason` has a description.